Overlaps, overflow and low-contrast text don't show up when the XML of a slide deck is read back. For that reason Claude is instructed to put every slide of a competitive landscape deck through standard visual verification checks before finishing. The instruction is the last item of the quality checklist in the competitive-analysis skill, part of the Market Researcher agent plugin in Anthropic's financial-services repository on GitHub.